**Q: I've been told that when Claude queries Rillet, it's working from current numbers and not from a synced copy. Is that accurate?**

Yes, that matches the claim in the Rillet plugin's listing in the Claude marketplace. The listing says: "Rillet runs on live data, not synced snapshots, so you get a real-time view of your books". A synced snapshot is a copy of data taken at one moment, which can fall behind the original until the next sync. According to the listing, Rillet does not work from such copies. The plugin connects Claude to your Rillet general ledger, and the real-time view is the result the listing attributes to running on live data.